Claude Opus 5.5, by Anthropic's account, follows instructions precisely and stays in scope. Anthropic says its writing is clearer than that of earlier models: it puts the most important information first, uses less jargon, and follows the writing rules it is given. On longer tasks, Opus 5.5 says plainly what it did, what it found, and what it needs from the user. These habits make its work easier to check, which Anthropic counts as a safety benefit as well as a practical one.